**Why gateway pods on EKS can do without instance metadata**

Claude apps gateway pods in the AWS example don't need the EC2 instance metadata service to authenticate to Amazon Bedrock on Amazon EKS. Their credentials arrive by another path: the AWS SDK takes a projected service-account token and exchanges it with AWS STS. That path exists because the pods are configured with IRSA (IAM Roles for Service Accounts). An operator who wants the pods cut off from `169.254.169.254`, the metadata address, can therefore do so with a Kubernetes egress NetworkPolicy.